**Why would a sentence-length cap in my system prompt make Claude Fable 5.2 read worse?**

Because Claude Fable 5.2 follows writing style rules closely. Give it a hard limit such as "one instruction per sentence, in 20 words or fewer" and the prose can come out choppy.

Fix it in two steps, in this order. First go through the prompt and remove the style rules you no longer need. After that, if the model writes final reports or handoffs, add Anthropic's "Communicating clearly" system prompt text, which asks for self-contained messages in plain words and full sentences, with flowing paragraphs where ideas connect. Make the system prompt change in new conversations only, since resuming a stored conversation with a changed `system` can return a 400 error.